**How to read Salesforce from a Small Business plugin skill**

In Anthropic's Small Business plugin, Salesforce's standard objects and fields never appear as tools of their own. The shared file crm-of-record.md says skills reach them through the four tools of Headless 360: `discover`, `describe`, `dispatch_readonly` and `dispatch`. The steps below apply when Salesforce is the business's CRM of record, meaning the one CRM that skills read.

1. **Use three steps for a search.** Run `discover` for "search records", call `describe` on the operation it finds, and execute it with `dispatch_readonly`. For anything selective, use SOQL, Salesforce's query language, through the query operation with the same three steps.

2. **Remember what `describe` covers.** It describes operations, not objects. To get a picklist such as the lead `Status` values, find an object-describe operation with `discover`, describe that operation, and run it with `dispatch_readonly`.

3. **Build the lead pool.** Read the `Lead` object with `IsConverted = false`. Salesforce keeps the row of a converted lead, so the filter is needed to exclude it.

4. **Read the pipeline.** Deals live in the `Opportunity` object, whose relevant fields are `Name`, `StageName`, `Amount`, `CloseDate`, `NextStep` and `IsClosed`. The deal's company comes from following `AccountId` → `Account.Name`.

5. **Log activity in the right object.** A call or an email is a `Task`, and a meeting is an `Event`. On either one, `WhoId` is the contact and `WhatId` is the opportunity.

The other CRMs in the mapping work differently at these steps. HubSpot searches with `search_crm_objects` and logs activity as a note on the contact timeline. Zoho CRM searches with `searchRecords` and logs to `Calls` / `Tasks` or a Note.